**Management wants to know whether switching from Anthropic's hosted Managed Agents service to our own server means budgeting for a rewrite of our workers. Does it?**

No. The workers you run for the hosted service can serve a self-hosted Claude Managed Agents server. Plan for reconfiguration instead. The process that polls for work needs the three values that `cma-server-admin bootstrap`, the server's admin CLI command, printed:

```text
export ANTHROPIC_BASE_URL='http://127.0.0.1:8400'
export ANTHROPIC_ENVIRONMENT_ID='env_...'
export ANTHROPIC_ENVIRONMENT_KEY='sk-ant-oat01-...'
```

Start that process with `histchars`, `HISTFILE`, and `INPUTRC` set. Next, apply the production changes: each session's container gets the work item's secret through `ANTHROPIC_WORK_SECRET_FILE` in place of the environment key, plus a server address it can reach, and SDK workers are built on the latest SDK version. Finally, check every session's image against the custom-image requirements for packages, shell settings, and the two wrapper scripts.